**Why doesn't `--workspace-id` work for my multi-workspace federation rule?**

*Our Claude federation rule is enabled for several workspaces. I pass `--workspace-id` to `ant`, and it seems to make no difference to authentication.*

That flag never reaches the Workload Identity Federation token exchange. A workspace ID is required for the exchange only when the rule is enabled for all workspaces or more than one, which is your case.

The SDK takes it from `ANTHROPIC_WORKSPACE_ID`. The `ant` CLI differs: it passes `ANTHROPIC_WORKSPACE_ID` into the exchange only through a federation profile. Give the CLI a federation profile that sets `workspace_id`, and set `ANTHROPIC_PROFILE` to that profile's name. For a rule enabled for just one workspace, `ANTHROPIC_WORKSPACE_ID` isn't required.